**Q: Our help docs are a mess of inconsistent formatting. What conventions does the `/kb-article` skill in Anthropic's customer-support plugin use for lists, bold, tables and the like?**

Its formatting rules match each device to a kind of content. H2 and H3 headers break a knowledge base article into scannable sections. Numbered lists are for sequential steps, while bullet lists hold items with no sequence. Bold marks UI element names, key terms, and emphasis. Code blocks hold commands, API calls, error messages, and configuration values. Tables present comparisons, options, or reference data. Callouts or notes carry warnings, tips, and important caveats. Under these rules, an error message goes in a code block and the name of a button goes in bold.